`{type: "enabled", budget_tokens: N}` is the fixed-budget form of the Claude API `thinking` parameter, and it is how older Claude models get extended thinking. `N` has a minimum of 1024 and must be less than `max_tokens`. Fable / Mythos 5/5.1/5.2, Opus 4.6+ and Sonnet 4.6+ should use adaptive thinking, `{"type": "adaptive"}`, instead. These Python SDK arguments satisfy both bounds for an older model:

```python
max_tokens=16000,
thinking={"type": "enabled", "budget_tokens": 4000},
```